**Q: My understanding is that Claude for Manufacturing skills aren't supposed to type any number from memory, even something simple like a percentage. Have I got that right?**

Yes. The core rule in the plugin's `shared/computed-figures.md` file, in Anthropic's claude-plugins-official repository, says that every count, total, ratio, percentage and "N of M" in user-facing output is produced by code run over the data in the current session and printed from that result. It continues: "A number is never retyped, rounded from memory, or paraphrased." A percentage is covered by name, and so is a phrase of the "N of M" kind. The one situation handled differently is a session with no code execution, where the skill is told to label the figure as counted by reading.